A repository's `.claude/settings.json` can supply allow rules for tools and plugin marketplaces, yet Claude Code may hold them back when you open the project. They belong to the repository-supplied content that is withheld until you approve the directory. You give that approval in a dialog, and the approval is known as workspace trust, after the workspace trust dialog where it is granted.